**My Managed Agents session usage lists cache reads and writes, yet I never enabled caching. Did I misconfigure something?**

No, that is expected. Prompt caching, which reuses already processed prompt prefixes to reduce cost and processing time, is always on in Managed Agents on Claude Platform. You don't opt in, and both cache reads and cache writes show up in the session's usage. Cache entries there use a 5-minute lifetime by default.

The Messages API behaves differently: caching there is opt-in through a `cache_control` field at the top level of the request or on blocks. Prompt caching has Beta status on Managed Agents, for all models, on the Claude API, Claude Platform on AWS, and Claude Models on Google Cloud (Anthropic managed).